When several Claude Cowork tasks serve the same effort, such as a set of research and drafting jobs on one topic, it helps to keep them in one lasting place. That workspace should hold the relevant files and links, the context, the instructions for Claude and a memory of its own. Cowork, available on paid Claude plans, provides this persistent workspace for related tasks under the name projects.